**Replacing hand-built URLs with a method call**

For months, an operations script at a solar panel installer has edited Claude's network rules by concatenating IDs into a long URL and parsing the JSON reply. The maintainer wants something tidier.

The Python SDK covers this. The rules are domain entries in a Claude Tag Bundle, part of the Claude Tag API (beta, available to Claude Enterprise organizations only, called with an Enterprise Admin API key). The entry's ID, which starts with `apr_`, is the first positional argument. `bundle_id`, `match` and `action` are keyword arguments, and an update takes `match`, `action`, or both.

```python
client = anthropic.Anthropic()

domain = client.beta.organization.claude_tag.bundles.domains.update(
    "apr_01Tk7mWb4XcQ9dF2yLs8Vn3e",
    bundle_id="capp_011CZkZjLP1cWxj5EtMmdgbq",
    match={"methods": ["GET", "HEAD"]},
)

print(domain.action.type)
```

The method returns the updated entry, so the script reads `domain.action.type` to see whether it is `allow` or `block`.